**When Resumable Messages can pause a turn**

Resumable Messages, a beta Claude API feature, can pause a turn and return a resumption token in three cases: the response stops at `max_tokens`, it stops at the server timeout, or it stops with `pause_turn`. The resumption token is what lets the turn go on. The client sends it back along with the complete content blocks, and Claude continues from where it stopped.